**Thinking blocks with `"thinking": ""` and how code loses them**

A thinking block whose text is empty is still complete on Claude models with preserved thinking, because its `signature` holds the reasoning, encrypted:

```json
{ "type": "thinking", "thinking": "", "signature": "..." }
```

Keep it. Filtering out all such blocks costs Claude that reasoning, and filtering out only some leaves a gap that makes later thinking invalid. Streaming adds another risk: a parser you wrote yourself can drop a thinking block that received no text. The SDK's stream helpers retain it.